**Q: I saw `anthropic_beta_telemetry_destination` in the Anthropic Terraform provider. What does it actually manage?**

It manages an OpenTelemetry destination, which is a place where your workspaces' spans are exported. The destination is made of four things: an OTLP/HTTP endpoint (your collector's address), the request headers sent with every delivery to that endpoint, the settings for what the exported spans contain, and the set of workspaces it covers.

Ownership sits at the organization level: a destination belongs to an organization rather than to a single workspace. Routing follows coverage. A workspace's spans go to every enabled destination that covers it, so a workspace covered by two enabled destinations has its spans delivered to both. The provider itself is in public beta, and breaking changes may require updates to your configuration.